**`enable_*` switches in Claude Commerce Agents**

An `enable_*` switch in Anthropic's commerce-agents configs is turned off when a business lacks a system entirely, such as a cart on a referral surface or order tracking. Switching it off removes that system's tools, prompt lines and grounding rule on every path: Messages API, Agent SDK and Managed Agents. Flows that depend on the missing system are parked under `skills/_staged/`. The merchant config offers the same kind of switch for listing edits, inventory, pricing and campaigns.